A wedding photographer keeps client galleries scattered across an external drive and her home folder, and she wants Claude to sort them in one pass. Copying each shoot into a scratch folder first takes her most of an afternoon.

Cowork in Claude Desktop fits this job. Version v1.46388.3, released 2026-09-04, added support for attaching your home folder, Windows Documents, AppData, the macOS Library folder, and whole drives. On that version she can attach the drive itself and skip the copying.

Some locations inside an attached folder or drive stay off-limits. Claude's own configuration and session data are excluded, as are certain credential and shell-startup locations. Examples include SSH keys, AWS and Google Cloud credentials, and bash, zsh and PowerShell profile files. Attaching her home folder does not open those files to Claude.